**The Workflow tool in the Claude API orchestration mode example only takes a list of strings. How would I support "if this fails, do that" or repeated steps?**

Move to sandboxed orchestration scripts, a typical addition in a production harness. In the Python example built on `claude-opus-5-6`, the Workflow tool accepts a flat list of subtask strings, runs them as parallel subagents, and then runs a verification wave over the results. A production version lets the model emit a short orchestration program instead, one that can contain branching, loops, and reduce steps. Your harness executes that model-written program inside an isolated interpreter. The example does not include this piece, so you build it yourself.